Data and markup reach an MCP app widget by different routes. HTML comes from a resource with its own registration, while plain text or JSON comes from the tool's handler and arrives in the iframe through the `ontoolresult` event. The host links them when Claude calls the tool: it sees `_meta.ui.resourceUri`, then fetches and renders the named resource. Anthropic's `build-mcp-app` skill describes this as a widget-enabled tool with two separate registrations.

```javascript
app.ontoolresult = ({ content }) => {
  const contacts = JSON.parse(content[0].text);
  render(contacts);
};
```